A session whose first retained inference call came at 14:02:11 UTC on July 9, 2026, and whose last is recorded at 15:47:33 UTC that day is the sample record returned by the Claude Compliance API's `GET /v1/compliance/apps/sessions/local`. Those moments are written as RFC 3339 UTC timestamps: `"created_at": "2026-07-09T14:02:11Z"` and `"updated_at": "2026-07-09T15:47:33Z"`. The session took place in Cowork in Claude Desktop, and the List local sessions response reports this through the `product_surface` field, which holds the value `"cowork"`.